`/litigation-legal:demand-received` is the command in the litigation-legal plugin of Anthropic's anthropics/claude-for-legal repository for handling a demand letter that the company has received. It is invoked with a path:

```
/litigation-legal:demand-received [path]
```

The command outputs a `triage.md`, the plugin's analysis of an inbound item's scope, merit, options and recommendation, plus an optional response draft. Like every output of the plugin, these are drafts for attorney review, not legal conclusions.